`initialize()` in Anthropic Sandbox Runtime (srt) probes the Windows network fence every session. It runs connects as the `srt-sandbox` account, using the account's own token and copies of that token with the integrity level lowered. Each lowered copy is tried on a socket created before the token is assumed and on one created after. If any of these connects gets out, `initialize()` refuses to start. They are made under the token a sandboxed command gets; where that token does not let a lowered copy be assumed, the attempt is reported as not made (the `lowered-integrity-unprobed` residual), not as a failure.